**Q: Two accounts to register as Claude API user profiles: a 40-person law firm that uses our drafting app, and a startup that pays us for raw API access. How many profiles, and what settings?**

Two profiles. A user profile stands for a customer, so the law firm gets a single one regardless of its headcount. The `access_type` field describes the relationship. The firm uses your product, so leave the field out and it defaults to `application`. The startup buys API access from you, so set `"passthrough"`. In the Python SDK:

```python
firm = client.user_profiles.create(name="Alder & Finch")

startup = client.user_profiles.create(
    name="Brightline Labs",
    access_type="passthrough",
)
```

Store each returned `uprof_` ID on the matching customer record, because creating a profile isn't idempotent.